**What goes in `kubeDnsUpstreamIP`, and do I need it on a default GKE Standard cluster?**

You need it. A new Google Kubernetes Engine (GKE) Standard cluster defaults to kube-dns with NodeLocal DNSCache, and for that setup `cma-sandboxes`, the Helm chart for Claude Managed Agents (beta) sandboxes, needs a top-level `gke` setting. Print the address first:

```bash
kubectl -n kube-system get svc kube-dns-upstream -o jsonpath='{.spec.clusterIP}'
```

Then put it in `cma-values.yaml` in place of `<address>`:

```yaml
gke: {dns: nodeLocalCache, kubeDnsUpstreamIP: <address>}
```

Leaving this out is easy to miss, because the install completes anyway. The problem shows up afterward, when the sandboxes are unable to resolve hostnames.